Correcting your answer to a Safety Case in Enterprise Frontier Safeguards (beta) is possible only until Anthropic reads a valid version. The first valid one read is the one that counts, and it's fixed from then on. Before that, the file can be replaced. Anthropic doesn't tell you when a version is invalid, so your team has to verify it against the validity rules. The object governed this way is the response file, named with the Safety Case's `rvc_` ID.